**Decision guide: does Legal Brain Agent fit your work?**

Legal Brain Agent (「LegalBrain エージェント」) is listed among the plugins on the Claude marketplace at claude.com/marketplace/plugins/legal-brain-agent. Four questions help in judging whether it suits a given team.

**Is the work legal work that draws on Japanese material?** The listing presents the plugin as a legal-specialized AI agent whose foundation is one of Japan's largest legal databases. A team whose research depends on such a database matches that description.

**Who will be using it?** The intended users are lawyers and corporate legal professionals. For them, the plugin's MCP server, the component that links Claude to the database, offers access directly from Claude to what the listing terms Japan's top legal database.

**Is there a paid contract, or a readiness to take one out?** This is a firm condition. The listing's note reads 「※ご利用には、LegalBrain エージェントのご契約(有料)が必要です。」, meaning that a paid LegalBrain エージェント contract is needed in order to use it. Adding the plugin to Claude does not take the place of that contract.

**Do answers need to show where they came from?** On this point the listing states: "All outputs include citations and are grounded in highly reliable sources, delivering substantiated answers that are practical for real-world legal work." The statement covers all outputs, not a subset. It is the listing's own claim about the product, and a team weighing the plugin should read it as such.